**Getting a token into a command that auto mode reviews**

Suppose a hook supplies a token to `gh pr list` in Claude Code, and the command stops running on or after February 16, 2027 because auto mode, with server-side review, may not run actions that a hook added a secret to. Move the secret into a variable assignment that leads the command, giving `GH_TOKEN=<token> gh pr list`. This applies only to Bash commands that read no variables. Any other action, and any command that stays blocked after the change, calls for a permission mode other than auto.